# Expansion, Renewal and Save Calls Compared

The call-types guide belongs to the call-prep skill of the Common Room plugin, a partner-built plugin in Anthropic's knowledge-work-plugins GitHub repository. Three of its call types rely on usage or engagement evidence, and each puts that evidence to a different purpose.

| | Expansion | Renewal/Retention | Save/Risk |
|---|---|---|---|
| Goal | Identify and close an upsell, cross-sell or seat expansion | Secure the renewal and address any risk | Understand and reverse a negative trajectory |
| What to examine | Product areas with the highest recent adoption; emerging teams or use cases | Engagement trend, open support tickets, champion status | Specific decline signals (what dropped and when); unresolved tickets |
| How to handle it | Lead with usage data showing value already delivered | Quantify value delivered, through usage stats and outcomes, as justification | Acknowledge the signals without being defensive; ask questions before presenting solutions |

An Expansion conversation uses the data as its opening. The guide advises presenting the expansion as a natural next step connected to the customer's business outcomes.

On a Renewal/Retention call, the numbers justify the renewal. Risk signals are to be addressed directly and proactively, and the guide says to have a retention offer ready if one is needed.

The Save/Risk call treats the data as a record of decline, so the guide puts questions ahead of solutions. The rep should still arrive with a concrete action plan.

Support tickets figure in two of the three. Renewal prep checks for open tickets and Save prep checks for unresolved ones, while the Expansion steps do not mention tickets. The thing held ready also differs: a retention offer for a renewal, an action plan for a save.